**One server, two installs, different Artifacts pages**

Seeing your own MCP App on the Artifacts page in Claude doesn't prove that other people see it. Suppose you added your server by URL for testing, while the same server is also offered through a Community listing. People who install from that listing can't open the app from the page, yet your URL-added connector still can. What differs is the global entry point, the mark on a tool that enables the listing, which Community installs don't have.